**Which batch type does a refusal come back as?**

*I assumed a refused request in a Claude API Message Batch would show up as `:errored`, so my Ruby retry logic only looks there. Correct?*

No, and your retry logic will miss those cases. In the Claude Ruby SDK, a refused reply has the result type `:succeeded`. A reply that was cut off before finishing has that type too. `:succeeded` therefore doesn't promise a complete answer.

The field that separates these cases is `result.message.stop_reason`, which says why the reply ended. Read it inside the success branch before accepting the text:

```ruby
client.messages.batches.results_streaming(batch.id).each do |entry|
  result = entry.result
  next unless result.type == :succeeded
  puts "[#{entry.custom_id}] #{result.message.stop_reason}"
end
```